A runaway build started through the Bash tool can stall a Claude Code session. Version 2.1.233, released on August 14, 2026, addressed this on Linux by adding memory cgroup (control group) support for Bash tool commands. The support was opt-in, so it has to be requested, and the variable for doing so is `CLAUDE_CODE_TOOL_MEMORY_LIMIT`.